**Wording for an instruction that turns off LaTeX**

*SMS study bot, Python SDK, Claude Opus 5.6. Need formulas like x^2/4, no markup. What exactly do I write?*

Claude's latest models default to LaTeX for math, so spell out both what to avoid and what to use in its place. This instruction does both:

```python
import anthropic

client = anthropic.Anthropic()

message = client.messages.create(
    model="claude-opus-5-6",
    max_tokens=1024,
    system=r"""Format your response in plain text only. Do not use LaTeX, MathJax, or any markup notation such as \( \), $, or \frac{}{}. Write all math expressions using standard text characters (e.g., "/" for division, "*" for multiplication, and "^" for exponents).""",
    messages=[
        {"role": "user", "content": "What is the area of a circle?"}
    ],
)

print(message.content)
```

The first part names the notations to drop, including MathJax, dollar signs and `\frac{}{}`. The last sentence gives the replacements: a slash for division, an asterisk for multiplication and a caret for exponents.